**Q: Local vs remote MCP server: what do I actually gain by going remote?**

Accessibility is the key advantage. A local MCP (Model Context Protocol) server requires installation and configuration on each device where you want to use it. A remote MCP server is hosted on the internet, so it is available from any MCP client with an internet connection. Someone who works on three computers would install and configure a local server three times, whereas a remote server needs no such installation on each machine. Otherwise the two function similarly, exposing tools, prompts and resources that Claude can use to carry out tasks for you.